**`block_ms`: wait time per poll**

`block_ms` (TypeScript: `blockMs`; Go: `BlockMs`) is a work poller option in the SDK helpers for Claude Managed Agents self-hosted sandboxes, a beta feature. The work poller, `work.poller()` in Python, claims sessions from the environment's work queue and gives them to your code. `block_ms` is the number of milliseconds that a single poll waits for work to arrive before it returns. A numeric value must be between 1 and 999, and the default is a 999ms long-poll. After a poll returns, the helper polls again automatically.